The marketing coordinator at a furniture retailer has product photos, showroom videos, and brochures stored in Cloudinary. Before asking his team to adopt anything new, he wants a one-line account of what a connector for Claude would be for and whether it handles more than pictures.

The Claude marketplace listing for the Cloudinary Asset Management MCP Server gives that account. It calls the product "A comprehensive MCP server for managing your Cloudinary assets." The listing then names four activities and three kinds of content: "Upload, organize, search, and transform images, videos, and files with AI-powered tools." By the listing's description, then, the coordinator's videos and brochure files fall within scope alongside the photos, and the work covered includes bringing media in, arranging it, finding it, and transforming it.